To read a list of an Anthropic organization's Workspaces into a Terraform configuration, use the Anthropic Terraform provider's `anthropic_workspaces` data source. The results arrive in `items`, an attribute list that can only be read. Five arguments shape the results, and each may be left out: `ids`, `include_archived`, `include_default`, `max_items` and `user_profile_ids`. The provider is public beta software, and a configuration refers to it with this address:

```hcl
source = "anthropics/anthropic"
```